# Reference: thresholds and time limits from Claude Code 2.1.299

Several behaviors in Claude Code 2.1.299 (October 14, 2026) hinged on a number.

| Number | Where it applied |
|---|---|
| 200K tokens, about 54 minutes | Idle compaction in the terminal |
| 11 minutes | `/btw` in non-interactive sessions |
| 28,000 levels | Values handed back by plugin hooks and workflow scripts |
| Seconds you choose | `--shutdown-drain-sec` |
| More than 100 members | Slack channels that Claude joins quietly |

**Idle compaction.** The roughly 54-minute wait fell inside the one-hour life of the prompt cache. A 200K+ token conversation idle that long was compacted before the cache expired, which spared the next message from reprocessing everything. `CLAUDE_CODE_IDLE_COMPACT_MIN_TOKENS` changes the token minimum and `"idleCompaction": false` in settings.json disables the feature; both require v2.1.290 or later.

**Side questions.** A `/btw` side question in a non-interactive session began returning a timeout error if it was still unanswered after 11 minutes.

**Nesting.** A value that a plugin hook or workflow script handed back was refused once it nested past 28,000 levels, and the error named the limit. For workflow scripts this was a reduction from 100,000.

**Shutdown.** On `claude self-hosted-runner orchestrator`, the new `--shutdown-drain-sec` option set how long the in-flight poll and running spawn hooks had to finish after SIGTERM, at which point the orchestrator stopped polling.

**Slack channel size.** Claude in Slack (Claude Tag) dropped its intro message when joining channels above 100 members. In that release it also learned to delete, on request, a canvas it had created in a channel, and it swapped strikethrough corrections for in-place edits with a short "Edited" note.